**Running a competitor teardown when plugins are admin-managed**

Some Claude Cowork users find that their admin controls plugins and has not yet made the one they want available. They can still run a competitive teardown by writing the request as an ordinary prompt, asking Claude to research the named competitors and produce the matrix. What they go without is the prebuilt starting point, the `/competitive-brief` skill in the optional Product Management plugin.